Adaptive thinking is the mode in which a Claude model decides for itself how much to think, with the effort parameter steering that decision. It is always on for Claude Fable 5.2, Claude Opus 5.6 and Claude Sonnet 5.6. Claude Haiku 5.5 also supports adaptive thinking, but unlike the other three models in the latest lineup it is not marked as always on.